Whether members can get a freshly uploaded Claude Desktop extension depends on the state of the organization's allowlist on Team and Enterprise plans. With the allowlist off, the extension is findable in the directory after the upload. With it on, uploading isn't enough, and the extension has to join the list. The route runs through **Organization settings > Connectors**, the three-dot menu on the extension's row, and **See details**. The confirmation **Extension added to allowlist.** follows a click on **Add to your team**.